The `principal` of an API key, as the Claude Admin API reports it, is the identity that the key acts as. It takes one of three forms, depending on the key type:

- Personal key: `{"type": "user_actor", "user_id": "user_..."}`
- Service account key: `{"type": "service_account_actor", "service_account_id": "svac_..."}`
- Workspace key: `null`

A service account is a non-human identity, with an ID that begins with `svac_`.